**Working with deals and their activities in Zoom Revenue Accelerator**

Listing deals, getting one deal's information, getting its activities and deleting an activity from it are the four tasks that the current Deals endpoints of the Zoom Revenue Accelerator API cover. In that order, the requests and operation IDs are:

```
GET    /zra/deals                      listAllDeals
GET    /zra/deals/{dealId}             getDealDetail
GET    /zra/deals/{dealId}/activities  geAllActivitiesFromDeal
DELETE /zra/deals/{dealId}/activities  DeleteActivityFromDeal
```

The third ID begins with `geAll`, which is exactly how the partner-built Zoom plugin in anthropics/knowledge-work-plugins records it.